An evaluator-optimizer workflow, as described in Anthropic's March 5, 2026 article "Common workflow patterns for AI agents—and when to use them," pairs two AI agents in an iterative cycle. One agent generates content, a second agent evaluates it against specific criteria, and the generator then refines its work based on that feedback. The cycle repeats until the output meets a quality threshold or reaches a maximum iteration count.